The deployment notes for a bike-share rebalancing service need a list of every name that operators can set before the Java process starts talking to Claude. The engineer writing them remembers only `ANTHROPIC_API_KEY`.

When the Anthropic Java SDK builds a client with `AnthropicOkHttpClient.fromEnv()`, it can read three settings, each available under two names:

| Setting | System property | Environment variable |
| --- | --- | --- |
| API key | `anthropic.apiKey` | `ANTHROPIC_API_KEY` |
| Auth token | `anthropic.authToken` | `ANTHROPIC_AUTH_TOKEN` |
| Base URL | `anthropic.baseUrl` | `ANTHROPIC_BASE_URL` |

If both names in one row are set, the system property takes precedence. The base URL defaults to `"https://api.anthropic.com"`, while the two credentials have no default. For a credential, operators should use the environment variable and avoid the `-D` flag, since other users of the same computer might be able to read the command line.